`user.message` is the event type that carries the kickoff prompt in the Field monitor deployment for Claude Managed Agents. It is the single entry under `initial_events`, and its `content` is a list with one `text` block:

```yaml
initial_events:
  - type: user.message
    content:
      - type: text
        text: |-
          Run your scan for the past 7 days and write this week's digest.
```

A scheduled run of the agent begins from this message, which asks for a seven-day scan and the week's digest.